`https://api.anthropic.com/v1/user_profiles/{id}/unlink` accepts a POST that unlinks a Linked billing customer through the Claude API (Claude Platform OAuth, beta). Put the customer's user profile ID in the path, your app's client ID in `oauth_app_id`, and your operator service account's access token in `ANTHROPIC_AUTH_TOKEN`. In cURL:

```bash
curl https://api.anthropic.com/v1/user_profiles/uprof_01HV9Z/unlink \
  -H "authorization: Bearer $ANTHROPIC_AUTH_TOKEN" \
  -H "anthropic-version: 2026-10-21" \
  -H "anthropic-beta: user-profiles-search-2026-08-30" \
  -H "content-type: application/json" \
  -d '{"oauth_app_id": "clid_01ABcDeFgHiJkLmNoPqRsTuV"}'
```

The response carries `revoked_connection_ids`, a list that is empty if no connection was active.